**Q: I set `limit=50` on the Claude per-user cost report and got more than 50 rows back. Bug?**

That is expected if you grouped by `cost_type` or `token_type`. On the legacy Claude Enterprise endpoint `GET /v1/organizations/analytics/user_cost_report` (API key with `read:analytics`), `group_by[]` breaks each user's row out by dimension, and it takes the same values as the bucketed `/cost_report` endpoint.

Rows created by `product`, `model`, `context_window`, `inference_geo` and `speed` count toward `limit`. Rows created by `cost_type` and `token_type` do not, so the `data` array can be longer than `limit`:

```
GET /v1/organizations/analytics/user_cost_report?starting_at=2026-03-01T00:00:00Z&limit=50&group_by[]=model&group_by[]=cost_type
```

Here the `model` split counts toward the 50, while the `cost_type` split adds rows on top.